Sixty messages per second is the ceiling on message rate, and roughly 1KB is the recommended upper size for a single message. Delivery happens on a best-effort basis without a guarantee, and messages stay inside one session. These figures and conditions describe the command channel of the Zoom Video SDK, as given in `command-channel.md`, the Web example in the Zoom plugin of Anthropic's knowledge-work-plugins repository.